Two tokens at a fishing-tackle retailer both reach the warehouse service, one for `/v1/` and one for `/v1/stock/`. Both saved cleanly. The developer now plans to explicitly permit the warehouse host as well, "just to be safe."

The Claude Tag API, in beta and available only to Claude Enterprise organizations, returns `409` for certain credential overlaps within a Bundle and accepts the rest. Accepted overlaps still affect Claude's requests. When several credentials match, Claude Tag sends the one that comes first in the order of precedence. If they sit at the same level, the developer can't choose which is sent.

The extra permission would make things worse. A request that matches both a credential and an allow entry can lose its credential in some channels. The retailer shouldn't add an allow entry for requests that its credentials already cover.